The location methods in the docx skill's redlining workflow tell Claude how to find the places in a Word document's XML where tracked changes go. The skill, shown in Anthropic's article on creating Skills, lists section or heading numbers (such as "Section 3.2" or "Article IV"), paragraph identifiers if paragraphs are numbered, grep patterns with unique surrounding text, and document structure (such as "first paragraph" or "signature block"). It also warns: "DO NOT use markdown line numbers", because they don't map to the XML structure.